Creating a sprite, destroying it and listing sprites each have a tool in the MCP server of the Sprites plugin for Claude. Sprites are described in the Claude marketplace as persistent, hardware-isolated Linux computers for running arbitrary code. The listing tool takes the plural form, `list_sprites`, while the other two use the singular: `create_sprite` and `destroy_sprite`. All three names put the verb first.